# Questions and answers: Anthropic's BAA and Covered Models

**Is signing the Business Associate Agreement (BAA) enough to be covered?**

No. The signature is one of two conditions. The other is reaching Anthropic's products through their HIPAA-ready configurations, a condition that Claude Code can also meet with zero data retention (ZDR). The organization itself still has to ensure that its use complies with the legal obligations that apply to it.

**Which setups give access to Covered Models, such as Claude Fable 5, while staying under the BAA?**

There are three. API workloads go through the HIPAA-ready API. Chat goes through a HIPAA-ready Claude Enterprise plan. Claude Code (local mode) and Cowork (local mode) also go through a HIPAA-ready Enterprise plan, with the HIPAA configuration applied to the two products together and with no ZDR for Claude Code.

**Does Chat need any change before members can use Covered Models?**

Not once HIPAA readiness is activated on the Enterprise plan. Chat there is an Eligible Service, the term for a configuration covered by the BAA, and it already operates with standard retention. An organization that hasn't activated HIPAA readiness must do so first.

**Our regular first-party Claude API organization has ZDR. Where does that leave us?**

That configuration is an Eligible Service, but Covered Models are out of reach from it.

**Can we use a standard API organization instead, since Covered Models work there?**

Only for work without protected health information (PHI). A standard API organization that has neither ZDR nor the HIPAA configuration can call Covered Models, yet it is not an Eligible Service, and PHI must not be submitted through it.